Since most of the reference `storefront.py` and `merchant.py` in `anthropics/commerce-agents` exists for the demo web apps, those files stay behind and a new service defines its own endpoints. It needs one to start a session, handing the principal to `SessionStore.start` at the spot real authentication later takes over. Another handles chat by sending each turn's `AgentEvent`s through `to_sse`, and `install_memory_routes` from `demo_common/memory.py` covers memory. Merchant agents also need apply and discard, modeled on `change_action`. This route list is set by the commerce-builder command `/scaffold-commerce-agent`.